**A long-serving employee matches no role while colleagues do**

One employee has collected memberships in many Microsoft Entra ID groups over the years, including a group that is mapped correctly on your self-hosted Claude Managed Agents server, yet no `roles` entry matches them. Entra ID omits group information from tokens for people in that position, so there is no `groups` claim to compare. You can prevent this by limiting what Entra ID emits to the groups assigned to the application. Alternatively, move to app roles and set `groups_claim: roles`, so that the server reads app roles in place of groups.